Converting a railway hobbyists' wiki into a static site means rewriting about nine thousand articles. The maintainer's prompt tells the agent to finish everything and deliver one big commit at the end.

That plan fits poorly with self-hosted Claude Managed Agents on Kubernetes or Docker Compose, where a sandbox lasts about 1 hour before the turn moves to a new one. Only some work crosses over. `/workspace` files stay, but `/tmp` files and unsaved memory store changes are lost, background commands do not restart, and the interrupted tool call either reruns from the start or, if the client approved it, returns an error.

In a long turn, have the agent upload or push its work as it goes:

```text
Convert articles in batches of 200. After each batch,
commit the results and run git push.
```